An upload made without an expiry has `expires_at` equal to `null` and remains in the Claude Files API until someone removes it. Only files uploaded with the optional expiry end on a schedule, and that expiry isn't a guaranteed-deletion control. Removing a file that has served its purpose is a free operation, and in TypeScript (SDK 0.119.0 or later) it is one line with `client.files.delete`:

```typescript
await client.files.delete("file_011CNha8iCJcU1wXNR6q4V8w");
```